The Security model for MCP tunnels in Claude Enterprise has two halves: what a tunnel protects, and what remains. It is one of several reference topics for the feature, next to Configuration, Network requirements, Setup repairs, Releases, and Wrong domain or ID. Credential lifetimes are a different subject. The connect token, for example, lets a tunnel client connect to the tunnel and receive its requests, and it lasts 90, 180, or 365 days.